**Telling a teammate which plugin an area uses**

Someone starting Claude Code in an unfamiliar part of the tree has no signal about which plugin that area's owners maintain. You can close the gap by committing a map from paths to plugins and writing a script that matches the launch directory, taken from the hook input, against it. Whatever plain text the script prints reaches Claude's context ahead of the first prompt, ready for Claude's opening reply. Register the script as a `SessionStart` hook.